Three requests land on the developer of a used-car listing assistant: tidy the search text before it's entered, trim dealer boilerplate from page text, and block further browsing once a daily quota is used up.

A single `execute` override handles all three in the browser toolset of the Anthropic Python SDK (beta). `MyBrowser` is the existing driver, and the helpers are the developer's own:

```python
class CarBrowser(MyBrowser):
    def execute(self, context, name, input):
        check_quota()
        input = tidy(name, input)
        result = super().execute(context, name, input)
        return trim(result) if name == "get_page_text" else result
```

`check_quota` raises `ToolError` to refuse the call; TypeScript code throws it. `tidy` changes the input before the parent's `execute`, and the SDK doesn't re-check that input. `trim` changes the result afterward. The override also makes the SDK count all members (browser actions) as implemented, so unserved ones need disabling in `configs`.